Reaching more channels with an authorization server that Claude Tag already uses is a matter of applying the server's bundle in more places, because a second connection isn't allowed. An organization can connect a given server just once through **Federated agent access**. An admin who enters the same token endpoint again is stopped before anything gets registered, and the **Connect an authorization server** dialog shows "This token endpoint is already connected. Manage it from the Authorization servers section."